**Honest question: what do I actually gain from agents being versioned in Claude Managed Agents? It feels like bookkeeping.**

Versioning gives you three practical things.

1. **Reproducibility.** A session, which is one stateful interaction with an agent, can be pinned to a configuration you know works by referencing the agent as `{type: "agent", id, version: 3}`.
2. **Safe iteration.** You can update the agent without breaking sessions that are already running on the older version.
3. **Rollback.** If a rewritten system prompt performs worse, you pin new sessions to the previous version while you work out what went wrong.

As an example of the third, say version 4 introduces a prompt regression. You start new sessions with `version: 3` and debug the prompt in the meantime.